**Short, practical AI lessons for life scientists new to AI**

A bench biologist, a computational researcher or a clinical scientist who has never used AI can still start learning, a few minutes at a time. Claude Academy offers lessons for this audience that last from 2 minutes to 7 minutes, and most consist of doing an exercise directly in Claude. These lessons make up AI Fluency for Scientists (beta), which is written for practicing life scientists and needs no AI background.